Credential precedence is the order in which the Anthropic SDK looks for a credential, stopping at the first place that yields one:

1. A constructor argument: an API key, an access token, or credentials.
2. `ANTHROPIC_API_KEY` or `ANTHROPIC_AUTH_TOKEN`.
3. `ANTHROPIC_PROFILE`, which names a configuration profile.
4. The Workload Identity Federation environment variables: `ANTHROPIC_FEDERATION_RULE_ID`, `ANTHROPIC_ORGANIZATION_ID` and `ANTHROPIC_IDENTITY_TOKEN` or `ANTHROPIC_IDENTITY_TOKEN_FILE`.
5. The active profile, resolved from `<config_dir>/active_config`, with a fallback to the profile named `default`.

Here `<config_dir>` stands for the SDK's configuration directory.